Developers who would rather not track content block positions by hand can leave that work to their SDK when rendering Claude Managed Agents previews (event deltas, beta). Those with custom bookkeeping needs can, in any language, keep a temporary map of preview text keyed by `(event_id, index)` and reconcile it per model request against the buffered event, which is the record. The ready-made route is the accumulator helper, present in all SDKs that support event deltas. It manages the `index` field, spelled `Index` in Go and C#.